**First day with the Anthropic Python SDK. I'd like an arrow-style print for each outgoing request and each reply. What do I write, imports included?**

Write a synchronous middleware, a function that the client runs around each request, and register it on `Anthropic`:

```python
from typing import Any

from anthropic import Anthropic, APIRequest, APIResponse, CallNext


def logging_middleware(request: APIRequest, call_next: CallNext) -> APIResponse[Any]:
    print(f"-> {request.method} {request.url}")
    response = call_next(request)
    print(f"<- {response.status_code}")
    return response


client = Anthropic(middleware=[logging_middleware])
```

`APIRequest`, `APIResponse` and `CallNext` come from `anthropic`, and `Any` comes from `typing`. The first print shows the method and URL before `call_next(request)` forwards the request. The second shows the status code after the response returns. Expect output for every attempt, since automatic retries pass through the function again. This form is for the synchronous client, as `AsyncAnthropic` accepts only async middleware.